Get Bundle Plugins is a beta method of the Claude API, grouped with the organization endpoints for Claude Tag. It returns the identifiers of the Plugins that one Claude Tag Bundle holds. A Bundle's Plugins are the ones that load in the sessions able to use that Bundle. The method is an HTTP GET request, with the Bundle named in the path:

```
GET /v1/organizations/claude_tag/bundles/{bundle_id}/plugins
```

The placeholder `{bundle_id}` is replaced with the identifier of the Bundle being inspected.